Mei builds a tool that summarizes support tickets, and she has been guessing the cost of each request by counting words in the ticket. The Claude Messages API makes the guess unnecessary. Every response includes a `usage` block with the exact token counts that are billed, for example:

```json
"usage": {
  "input_tokens": 780,
  "output_tokens": 41
}
```

The cost of one call is `input_tokens` times the model's input rate, plus `output_tokens` times the model's output rate. Both rates are given per million tokens, and Claude's pricing page lists the current ones.

Mei should read the counts from `usage` separately for each model she tries, because models don't all split text into tokens the same way. Claude Sonnet 5 and Claude Opus 5 use a newer tokenizer that produces approximately 30% more tokens for the same text, while Claude Haiku 4.5 uses the previous one.